Fifteen minutes of setup gets a product counsel a risk calibration table showing what blocks versus what ships at their company, plus an escalation matrix, review framework categories, a house memo format and launch tracker integration. Two minutes covers less: role, whether review works as a formal gate or as advisory, and whether the product/practice context is consumer, enterprise or both, with sensible defaults filling the rest. These are the full and quick paths of the cold-start interview in `product-legal`, a plugin in Anthropic's claude-for-legal repository.